**Q: I've written plenty of GitHub workflows. What's the common skeleton behind the Claude Code Action PR review examples?**

The basic, progress-tracking and path-filtered review examples in the Claude Code Action solutions guide share one structure. The job runs on `ubuntu-latest` with three permissions, checks out the code at depth 1, and then calls the action with an API key:

```yaml
runs-on: ubuntu-latest
permissions:
  contents: read
  pull-requests: write
  id-token: write
steps:
  - uses: actions/checkout@v6
    with:
      fetch-depth: 1

  - uses: anthropics/claude-code-action@v1
    with:
      anthropic_api_key: ${{ secrets.ANTHROPIC_API_KEY }}
```

Each example also passes two more inputs under the action's `with:` block: a `prompt` containing the review instructions and `claude_args` containing the list of allowed tools. The three differ in their triggers, their prompts and tool lists, and whether `track_progress: true` is set.